# Troubleshooting: `@claude steward` seems to do nothing

**Applies to:** PR Steward, the Claude Code feature that works on GitHub pull requests, when you start it by comment on github.com.

**Symptom:** You commented `@claude steward` and PR Steward didn't start.

**Before anything else:** Scan the pull request for a comment from PR Steward. If it posted one, find the explanation that matches the comment's wording and follow it. Silence is also possible, because several causes leave no trace on the pull request. In that case, test the causes one at a time, beginning with your own comment.

**Your comment has no 👀 reaction.** Two checks apply:

- Did you post a new comment? Editing an existing comment to add the command isn't the same thing, so post it fresh.
- Does your account have write access to the repository?

**Your comment has a 👀 reaction, but the `claude-pr-steward-watching` label never followed.** Look at where you put the command. It belongs at the very start of a top-level comment:

```
@claude steward
```

If the placement is correct, move on to the other reasons PR Steward may not start, such as the kind of pull request or a setting that keeps it off.

**A cause that is quick to rule out:** open the pull request description for editing and search for this marker:

```
<!-- claude-pr-steward-disable -->
```

PR Steward skips any pull request whose description contains it. Delete the marker from the description first, and comment `@claude steward` afterward.